**The EFS template has a lot of lifecycle rules. If I'm creating the bucket myself, can I keep only the ones that seem relevant?**

Copy all of them. When you create the Amazon S3 bucket for customer-owned storage in Enterprise Frontier Safeguards (EFS, in beta) with your own tooling, take three things from the CloudFormation template in the Claude Console: its lifecycle rules, its S3 Inventory configurations, and its bucket policy. Add no lifecycle rule of your own.

**Test setup** enforces this in both directions. Leave out one of the template's required lifecycle rules and the test fails. Add an extra rule that expires objects and the test fails as well.